What did the `retry-after` header say when the Claude API returned an error? With the Anthropic Java SDK, the answer is on the thrown exception. Every exception for an error response extends `AnthropicServiceException`, so catch that class, reach the response's headers through `headers()`, and look up one header by name with `values(...)`. Expect a list of values back from the lookup. The complete expression is `e.headers().values("retry-after")`, shown here in a handler that logs and rethrows.

```java
try {
    Message message = client.messages().create(params);
} catch (AnthropicServiceException e) {
    System.out.println("retry-after values: " + e.headers().values("retry-after"));
    throw e;
}
```